`response.usage` reports the tokens of a single Claude API response through `input_tokens` and `output_tokens`. An agent loop makes many requests, so its total is the sum across all of them. The Claude Cookbook's programmatic tool calling tutorial keeps this running total in Python with the Anthropic SDK, together with a count of API calls and the elapsed time from `time.time()`, to establish its traditional tool calling baseline.

```python
total_tokens = 0
start_time = time.time()
api_counter = 0

# after each response
api_counter += 1
total_tokens += response.usage.input_tokens + response.usage.output_tokens

# on exit
elapsed_time = time.time() - start_time
```